A contractor named Tomasz is writing a Windows tool that captures video frames from a client's training sessions. His program starts, but every attempt to receive a participant's video fails.

For this case, the Windows Meeting SDK reference in the partner-built Zoom plugin names two causes: the app is not in the meeting, or it has no recording permission. It lists four steps:

1. Confirm that the meeting status is `MEETING_STATUS_INMEETING`, which means the app is in the meeting.
2. Call `StartRawRecording()` first.
3. Check recording permission with `CanStartRecording()`.
4. Subscribe to video only after recording has started.

Order matters here, since the subscription belongs after the start of raw recording. Tomasz finds that his code subscribed while the status was still `MEETING_STATUS_CONNECTING`, so he moves the subscription until after the app has joined and recording is running.